**Scopes needed to invite a managed user in Claude Enterprise**

Having `write:members` alone is not enough to invite someone into a Claude Enterprise organization as a managed user. That invitation needs two scopes together, `write:members` and `write:rbac_groups`. The only other role that a Claude Enterprise organization takes on an invitation is `user`. Either value, `managed` or `user`, is sent in the `role` body parameter of the Create Invite operation in the Claude API, which is reached at `POST /v1/organizations/invites`.